A customer-facing chat tool for a ski-rental chain depends on quick replies, so its developer pays for the speedier output option on Claude Opus 4.8. She wants to keep that option and needs to know which model to plan around.

The option is fast mode, which her Claude API requests to `claude-opus-4-8` turn on with `speed: "fast"`. Anthropic deprecated fast mode for Claude Opus 4.8 on October 30, 2026, and named Claude Opus 5.5 as the model to migrate to for anyone who wanted to continue using it. Her plan is therefore to move the rental chat to Claude Opus 5.5. The same announcement scheduled removal for November 30, 2026, after which requests pairing `claude-opus-4-8` with `speed: "fast"` would return an error.